**Q: The `verify` tags clutter the timeline. I figure it's fine to have Claude strip them out of a `/chronology` draft so it reads more cleanly?**

The skill says otherwise. Anthropic's litigation-legal `/chronology` skill tells Claude never to strip or collapse provenance tags, the inline labels that show where an entry came from. According to the skill, entries tagged `verify`, such as `[web search — verify]` or `[model knowledge — verify]`, carry higher fabrication risk than entries drawn from documents, so they should be checked first. The tags are described as counsel's fastest signal about which entries need verification before being pulled into a brief or a statement of facts. Removing them would erase that signal.